**Our files use an in-house extension that nobody else has heard of. Must I convert or rename them to something standard before an agent session will take them?**

No conversion is required on account of the extension. An agent in Claude Managed Agents (beta) can work with any file type that is mounted in its session's sandbox. The usual categories are source code, data files such as `.csv`, documents such as `.md`, archives such as `.zip`, and binary files. They illustrate the range and are not a closed list of what is allowed.

If your format is binary, the agent processes it with appropriate tools. Give the upload a descriptive name so the agent can identify it, and remember that the mounted file is a read-only copy, with modified versions written to new paths.